Sustaining and expanding a retailer's AI capabilities takes ongoing work: developing best practices so that functions implement AI consistently and share knowledge, giving technical support and troubleshooting to users who run into challenges, and testing new use cases in a systematic way. Anthropic advises creating specialized teams for this work. Its Enterprise AI Transformation Guide for Retail calls these teams centers of excellence.